Opening a pull request against the Model Context Protocol (MCP) specification repository is restricted, so a first-time contributor cannot do it directly. The way to earn that ability is activity, either on issues or in working groups and interest groups. What is required, and who acts as sponsor for a newcomer, is set out under the Member role of the contributor ladder. Those who qualify become members of the `modelcontextprotocol` organization on GitHub, the only people who can open such pull requests, and they work according to CONTRIBUTING.md.